Tax season is coming, and the developer of a bookkeeping app wants to lift the spending cap on a nightly reconciliation agent for a few weeks, then put it back. She hesitates, fearing that removal is permanent, and considers rebuilding the whole recurring job.

No rebuild is needed. Her job is a scheduled deployment in Claude Managed Agents (beta header `managed-agents-2026-04-01`), and a deployment's `budget` follows different update rules from a session's. The field is accepted on both create and update. Sending this on update clears the cap:

```json
{"budget": null}
```

A cleared budget can be re-added later with another update. The `amount` is a string in cents, so this restores a $20 cap:

```json
{"budget": {"type": "limit", "max_list_cost": {"amount": "2000", "currency": "USD"}}}
```

Either change takes effect from the next session that the deployment fires.